Claude Tag channel managers who worked fine in their Slack channels can turn up as **Not in effect** even though nobody removed them. Re-adding them isn't needed, since the custom role and its group still exist. What's missing is a mapped group that covers them and puts them on the **Custom roles** level. On the Enterprise plan this follows from enabling identity provider management after the managers were moved by hand: the next sync resets all members' levels from the group mappings.